Claude Code Review costs always appear on the organization's Anthropic bill. This holds even for organizations that use Amazon Bedrock, Google Cloud's Agent Platform, or Microsoft Foundry for other Claude Code features. The reviews of pull requests are charged to the organization on token usage through usage credits, and the provider used for the rest of Claude Code doesn't change where those charges show up.